**The role object in List Compliance Roles**

A role object is one entry of the `data` array returned by List Compliance Roles in the Claude Compliance API. It has five fields: `id`, `name`, `description`, `created_at` and `updated_at`. `name` is the role name and `description` is the role description, and both are strings.

```json
{
  "id": "rbac_role_01SGBg3kEnZrdsVR2QmyJbvD",
  "created_at": "2025-03-12T18:22:41.123456Z",
  "description": "Full administrative access to organization settings and members",
  "name": "Organization Admin",
  "updated_at": "2025-03-14T09:05:17.456789Z"
}
```